# Code review: argument names in an MCP prompt request (Python)

**Context.** The change adds prompt support to a Python client for the Model Context Protocol (MCP). An MCP prompt is a set of user and assistant messages defined on the server. Prompt functions on the server can accept parameters, and this server's document formatting prompt, named "format", takes one:

```python
def format_document(doc_id: str):
    # The doc_id gets interpolated into the prompt
```

The submitted client method and its call site:

```python
async def get_prompt(self, prompt_name, args: dict[str, str]):
    result = await self.session().get_prompt(prompt_name, args)
    return result.messages
```

```python
messages = await self.get_prompt("format", {"document": "plan.md"})
```

**Comment 1, approved.** The method is correct. It hands the prompt name and the arguments dictionary to the session's `get_prompt` and returns `result.messages`, so the caller receives one specific prompt with its arguments interpolated.

**Comment 2, change requested.** The call site uses the key `document`, but `format_document` expects `doc_id`. The dictionary should contain the keys that the prompt function expects, because the MCP server passes them to the function as keyword arguments. That is the route by which dynamic content reaches the prompt template. Please rename the key:

```python
messages = await self.get_prompt("format", {"doc_id": "plan.md"})
```

**Comment 3, before deployment.** Test this prompt thoroughly before it is deployed. While testing, check it against the other best practices for MCP server prompts: it should be relevant to the server's purpose, use clear and specific instructions, and work well with the available tools. Also think through which arguments users will need to provide, which for this prompt is a document ID.